**From tutor to examiner in one session**

A language-learning app runs one Claude Managed Agents (beta) session per lesson. Halfway through, the agent should stop acting as a patient tutor and act as an examiner. Later the app shortens the allowed answer length, and then it looks up the learner's current timezone. A new persona, revised constraints and context fetched at runtime are the standard reasons to update system-level guidance mid-session. As long as the session's model supports the event, each change can be delivered as a `system.message`.